**Sources of `user.custom_tool_result`**

`user.custom_tool_result` is the Claude Managed Agents (beta) event that answers a custom tool call, and the `user` prefix doesn't prove that your client sent it. In a session with async tools, the server writes this event when it closes a call, and a script written by the agent can send it too. A client shouldn't assume that each one on the stream is its own.